A podcast show-notes generator on Claude Fable 5.2 wraps every call in a home-made loop that resends on any failure. One job keeps failing with a 400 saying a `thinking` block "is bound to a different conversation", so the developer calls `count_tokens` on the same body to investigate and gets the same error.

Both results are expected on the Claude API. The error comes from the history-editing check: the system prompt, tool list, or an earlier message changed since that thinking block was produced. Retrying the same body never clears it, and `count_tokens` can return the same 400. The body has to change. The developer can strip the named thinking block and every later one (all of them if the history has `role: "system"` messages or two same-role messages in a row) and retry once, or resend with `thinking.block_binding.prefix_mismatch_behavior: "drop_block"` under beta `thinking-binding-controls-2026-08-01`.